Before touching production, the developer of a choir's rehearsal-notes tool writes a checklist of what will behave differently once one old line leaves her HTTP client: `anthropic-beta: files-api-2025-04-14`.

Without that header, the Files API changes in four places:

1. Lists return `{ data, next_page }`. Pass `next_page` back as the `page` query parameter, request up to 100 `ids[]`, or use the SDK auto-pagination helpers.
2. `before_id` and `after_id` return a 400 error, so her current loop must be rewritten. Requests carrying `managed-agents-2026-04-01` are an exception and still accept those cursors on `GET /v1/files`.
3. `expires_at` is always present on file objects and is `null` when a file has no expiration.
4. `Content-Type` on the uploaded file part becomes optional, and the type is detected when it is omitted.

`ids[]` cannot be combined with `page` or `limit`.